Pending is the outcome `axt-verify` assigns to an Access Transparency event whose index lies beyond the latest published checkpoint of the transparency log, which is in beta. A checkpoint is the signed statement that commits to the log's entries so far, and a pending result is normal for a short time after an event appears. In `axt-verify run`, the tool records the event and verifies it on a later run once a checkpoint covers it. If that takes longer than 24 hours, the event fails.